**Need replacement OAuth tokens for a Linked billing customer whose connection includes `offline_access`. Shortest path?**

Unlink the customer, then have them link again. In Linked billing, the Claude Platform beta that bills Claude API requests to a customer's Claude organization, a connection scoped `billing:attribution offline_access` doesn't issue new tokens on a repeat approval. Send the customer to approve those same two scopes while the connection exists, and the code exchange returns `invalid_grant`. That failed attempt leaves the connection unchanged, but it also gives you no tokens. Whoever approves the new link needs the Admin or Billing role in the customer's organization. The one-step route, where approving again returns a new access token, applies to connections that have `billing:attribution` alone.